You may want a fixed OAuth callback port for a Model Context Protocol (MCP) server while leaving client registration to Claude Code. With `claude mcp add-json`, leave out the client ID and the `--client-secret` flag, and put a single entry in the `oauth` object of the JSON config. That entry is `callbackPort`, shown here with port 8080:

```bash
claude mcp add-json my-server '{"type":"http","url":"https://mcp.example.com/mcp","oauth":{"callbackPort":8080}}'
```